**Forced tool use can land on a wait**

A request to the Claude API sets `tool_choice` to `any`, and the response is a request to wait rather than a call to one of your custom tools. That is possible wherever forced tool use is allowed, because the async tools wait tool (`wait_20261101`) counts as one of the request's tools. A `tool_choice` of `tool` may name it directly, too. Build the tool loop to answer such calls at any point: once the wait tool is in `tools`, Claude, on models that support async tools, can call `wait` even with nothing running.